AWS CloudTrail is where Anthropic's calls show up for customers who use Amazon S3 as customer-owned storage in the Enterprise Frontier Safeguards (EFS) beta. The customer creates roles that give Anthropic access to the bucket, and the logs in the customer's account record each time Anthropic assumes one of those roles.